Aisha is reviewing a teammate's Python code for a library help-desk chat built on the Claude API. The teammate wrote a loop that inspects each piece of Claude's reply and decides which pieces to copy into the conversation history. Aisha wonders whether there is a single thing to store instead.

There is: `response.content` is Claude's whole reply. A reply comes in pieces called blocks, commonly thinking blocks (Claude's thinking before the answer) and text blocks (the answer). Saving `response.content` to the history therefore saves every block, with no choosing required.

This matches what an app should do anyway, which is to keep every block exactly as Claude sent it, even those that look empty, as thinking blocks do by default with Claude Opus 5.6. Aisha suggests removing the loop and storing `response.content` as Claude's reply in the list.